Before planning an agent that reacts to incidents overnight, platform lead Gareth wants to know whether his existing MCP client and server can already do this, or whether something must change first.

The feature he needs is MCP Events (`io.modelcontextprotocol/events`, in Beta). It is an extension to the core Model Context Protocol specification, not part of the core, and it requires protocol revision `2026-07-28` or later. Both sides must opt in explicitly, so support in only the client or only the server isn't enough. The opt-in uses the standard MCP extension negotiation mechanism.

Gareth checks the protocol revision on both ends and confirms that each one supports the extension. For the full specification he reads the modelcontextprotocol/ext-events repository on GitHub, and for the reasoning behind the design he turns to SEP-3415.